# FAQ: joining a Claude Team or Enterprise organization and handling a personal account

**What are the ways to join?**
One is organization discovery, which offers your company's organization when you sign up with a work email address. You can also join through an invite link from an admin or an email invitation from an admin or existing member, or an admin can add you directly from admin settings.

**Why did my invite link stop working?**
A link no longer works after the admin disables or regenerates it. Ask your admin to share a new link.

**Must I give up my personal Claude account?**
No. With a Free, Pro, Max or Ultra account on the same email address as the organization, you may keep both and switch through the account menu. The alternative is to use your organization only.

**What happens if I use the organization only?**
You select "Bring what you can" or "Start fresh." With "Start fresh," nothing moves. Following either choice, your personal account closes and will be deleted under Anthropic's data retention practices.

**Does "Bring what you can" transfer everything?**
It does not. Custom skills, Claude Docs and your connected apps, for example, don't move.

**When do I make this choice?**
Team plans prompt you as you accept the invite. Both Team and Enterprise plans let you start the migration from Settings > Account whenever you like after joining.

**Which account do I start the migration from?**
Begin in your organization account. If you are signed in to the personal account, click your initials or name in the lower left corner and switch first.